**Q: Real projects are messy. Things break and plans change halfway through. How does Anthropic picture an agent coping with that over a long stretch?**

Anthropic's 2026 Agentic Coding Trends Report predicts that agents will handle what it calls "the messy reality of software development." It expects long-running agents to plan, iterate and refine across dozens of work sessions. Along the way they would adapt to discoveries, recover from failures and maintain coherent state throughout complex projects. This accompanies a forecast that task horizons will expand from minutes to days or weeks, with agents working autonomously for extended periods to build and test entire applications and systems. Humans stay involved through periodic checkpoints.